A `stop_reason` of `model_context_window_exceeded` tells a Claude API developer that generation ran into the limit of the context window and stopped there. It can occur because the API accepts a request whose input plus `max_tokens` is larger than the window. To learn the size of a conversation ahead of time, use token counting, which measures it before the request is sent.